**Q: I'm a new organization owner in Claude for government. Where do I see how much money we have and how many seats we've got?**

Open the Billing page in the organization admin portal. It is meant for organization owners, and it brings three things together: the balance your organization spends from, any spend caps set on your organization, and your seat allocation. The balance belongs to a billing account, which is the funding pool that pays for one or more organizations in your tenant. Note that the balance figure itself only shows if your organization uses self-managed seat tiers and either manages that account or is the only organization on it. Otherwise the page tells you why no balance is displayed.